A technical writer, Paolo, built a Claude Code extension that drafts release summaries in a side pane. The pane stayed blank until the whole draft was done. A second feature asked the model for a category list in JSON, which he extracted with regular expressions.

Claude Code 2.1.333 (November 30, 2026) improved both paths for mods, the plugin code that makes `$` calls. It added `$.model.stream`, which reads a model completion piece by piece as it is written, so Paolo's pane can fill in gradually.

On `$.model.complete`, the release added `schema` for JSON replies and `thinking` for extended thinking. Paolo passes `schema` for his category list. Results of `$.model.complete` also began naming the model that answered, which he can show beside the output.